Every detail looks right to the cloud team at a freight-tracking company: the deploy completed with the Claude Console's file, the AWS account ID and region match, and the command ran unedited. Still, **Test setup** lists several failures, starting with "Anthropic could not assume the verify role", followed by messages that a role "must have the setup template's trust policy". The team is about to rewrite the role definitions.

For customer-owned storage on Amazon S3 in Enterprise Frontier Safeguards (EFS, in beta), the next thing to check is whether an AWS organization policy blocks Anthropic. One policy that refuses Anthropic can produce all of those failed checks, so a long list doesn't have to mean many separate faults. When a policy is responsible, the CloudFormation or Terraform setup files can stay as they are. After fixing the policy, the team tests again.